**I'm building on the Zoom Video SDK for Web. I assumed I could grab the media stream right after `init` and have it ready before the user enters the session. That's fine, isn't it?**

No. On Web, `client.getMediaStream()` is only valid after `join`, so calling it between `init` and `join` is too early. The partner-built Zoom plugin in Anthropic's knowledge-work-plugins repository lists this timing as a common gotcha in its Video SDK session lifecycle reference. Move the call so that the sequence runs: create the client, `init`, `join`, and only then `client.getMediaStream()`. Starting audio and video comes after you have the stream. The reference states the validity rule specifically for Web.